**`RBACGroups.Get` and `RBACGroups.List` (Anthropic Go SDK, beta)**

`client.Beta.Organization.RBACGroups.Get` retrieves one RBAC (role-based access control) group. Given a context and an `rbacGroupID` string, it calls GET /v1/organizations/rbac_groups/{rbac_group_id} and returns `*anthropic.BetaRBACGroup`. `client.Beta.Organization.RBACGroups.List` retrieves a page of groups: it accepts an `anthropic.BetaOrganizationRBACGroupListParams` query, calls GET /v1/organizations/rbac_groups, and returns `*pagination.PageCursor[anthropic.BetaRBACGroup]`. The Anthropic Go SDK provides both as beta methods.

```go
group, err := client.Beta.Organization.RBACGroups.Get(ctx, rbacGroupID)

page, err := client.Beta.Organization.RBACGroups.List(ctx,
	anthropic.BetaOrganizationRBACGroupListParams{})
```